A support manager at a software company asks why some agents can search tickets from Claude and others cannot. The developer of the team's admin dashboard can see role names in Claude Enterprise but wants to display what each one allows.

The Admin API endpoint `GET /v1/organizations/rbac_roles/{rbac_role_id}/permissions` answers this, given the `read:members` scope. It returns `rbac_role_permission` rows for a custom role. Every row pairs a `resource`, the thing it applies to, with an `action`, what it grants there. A resource is the organization's product features, a connector tool, a connector OAuth scope, one connector, or every connector. In Python:

```python
client = anthropic.Anthropic()

permissions = client.beta.organization.rbac_roles.permissions.list(
    "rbac_role_01CdEfGhIjKlMnOpQrStUv", limit=20
)

for permission in permissions:
    print(permission.action)
```

A ticket-search grant looks like a `connector_tool` resource with a `connector_id`, `tool_name` set to `search_tickets`, and the action `use`.